**Empty `data` array but `has_more` is `true` on project attachments. Bug?**

That's a valid response. In Claude's Compliance API (Claude Enterprise only), a page of the project list or the attachment list can contain fewer entries than `limit`, or none, while more results remain. Stop only when `has_more` is `false`.

Both lists use an opaque `next_page` token, unlike chats and the Activity Feed, which use `first_id`/`last_id` cursors. Send the token back as the `page` query parameter:

```bash
curl --fail-with-body -sS -G \
  "https://api.anthropic.com/v1/compliance/apps/projects/claude_proj_01KGp4eZNug9ri4kE35RSppq/attachments" \
  -H "x-api-key: $ANTHROPIC_COMPLIANCE_ACCESS_KEY" \
  -H "anthropic-version: 2026-10-21" \
  --data-urlencode "page=$NEXT_PAGE"
```

Here `$NEXT_PAGE` holds the previous response's `next_page` value.